**How to read a test-fixture thread in anthropics/oncall-kit, using INC-2040**

Anthropic's GitHub repository `anthropics/oncall-kit` holds the On-Call Kit, a set of playbooks, templates and a guided setup for running an on-call with Claude. The repository includes a file that looks like a real incident thread and is not one. These steps walk through it.

1. **Check the path.** The file is `test-fixtures/corpus/threads/INC-2040.md`. It sits under a directory named `test-fixtures`.

2. **Check the heading.** The title line labels the thread as invented:

```
# INC-2040 — 2026-06-20 (FICTIONAL — test fixture)
```

3. **Follow the stages of the made-up story.** The thread opens with a bot announcing that an alert named `deploy-error-rate` is firing. A fictional responder takes it on and lists investigation steps, such as comparing the release with the previous one and checking canary results. Then come a stated root cause ("rollback itself failed: schema already migrated"), a stated fix ("fixed-forward"), and a closing message that metrics are back to baseline and the incident is being resolved.

4. **Treat every detail as invented.** The person, the date and the technical particulars in INC-2040 describe no real event. What the file shows is the shape of an incident thread, running from alert through investigation, root cause and fix to resolution.

The README draws on real history in a different place: the kit's guided setup drafts playbooks from a team's own past incidents. INC-2040 is no team's history. The repository is a reference implementation, and its README says it is not maintained and does not accept contributions.